**Q: If we move from Zoom's Download an invoice file endpoint to the v2 version, the OAuth scope stays the same, yes?**

Yes. The Zoom plugin's granular scopes reference in Anthropic's `knowledge-work-plugins` repository gives both Zoom Billing endpoints, Download an invoice file and Download an invoice file (v2), the same scope:

```
billing:read:download_invoice_file:master
```

No separate v2 scope appears in the file, and neither endpoint is listed with an `:admin` variant. A similarly named scope, `billing:read:download_invoice_reports:master`, belongs to a different endpoint, Download subaccounts' billing invoice reports, so the `file` and `reports` endings are worth checking when copying the string.